A sports-statistics site reaches Claude from people's laptops, from background jobs and from plain API keys. Its homemade log records only key names, so nobody can say who is really behind the traffic.

The Usage and Cost Analytics API (beta) answers with its `actor` dimension, meaning whoever a request is attributed to. An actor is one of these:

- a user
- a service account
- a federated cloud identity, which is an AWS or Google Cloud principal, for organizations that access Claude through their cloud platform
- the API key itself, when none of the others is behind the request

After grouping, each row's `actor` is an object, and its `type` names the kind. Usage that can't be tied to any identity shows `actor: null`. In the Python SDK:

```python
client = anthropic.Anthropic()

rows = client.beta.organization.analytics.usage.list(
    starting_at="2026-09-01T00:00:00Z",
    ending_at="2026-09-08T00:00:00Z",
    group_by=["actor"],
)
```